Zoom OAuth error codes 4709, 4711 and 4735 each have a distinct meaning in the zoom-oauth skill, the authentication reference of the partner-built Zoom plugin (anthropics/knowledge-work-plugins). Code 4709 is a redirect URI mismatch. Code 4711 is a scope mismatch. Code 4735 is an invalid refresh token. The skill's quick reference sends them to its Redirect URI Issues, Scope Issues and Token Refresh pages respectively.